**Q: I've written grant reports for years. What does teaching Claude where our organization keeps things actually get me when a deadline arrives?**

Claude Academy's tutorial "Claude for nonprofits in action: getting started" shows the payoff with exactly that task. An operations lead first has Claude learn where her organization keeps everything, and Claude saves that map to memory. Weeks go by, and then a grant report comes due. Claude goes straight to the right tools and drafts the report. The earlier setup consisted of a few quick rounds of questions from Claude and the operations lead connecting one tool that Claude couldn't reach yet.